Yardi Matrix is a plugin listed in the Claude marketplace on claude.com, where it can be added to Claude. Its listing describes it in one line as "Real estate market intelligence from Yardi Matrix." The page is at https://claude.com/marketplace/plugins/yardi-matrix, offers an "Add to Claude" link, and names the 24 tools that the plugin includes.